Among Anthropic's models, Claude Haiku 5.5 (model ID `claude-haiku-5-5`) is the choice for speed-critical applications on the Claude API. It delivers the fastest response times and maintains high intelligence. A setting named effort serves as its main control over both speed and cost, and the `low` level of that setting is the cheapest as well as the fastest.